The StockPilot workshop (W5 of Code with Claude 2026) asks participants to decompose an overgrown inventory agent with three means: Skills, code execution and one well-placed subagent. The agent runs on Claude Managed Agents, abbreviated CMA, and participants run evals after every change to see which tasks flip. Although the workshop names MCP as the production data-access pattern, its own data consists of CSV files uploaded to the CMA sandbox, described as "same lesson, simpler plumbing."